**Viewing Zoom divisions and their members**

Listing divisions, fetching one division and listing the members of a division are three Zoom API calls: List divisions, Get a division and List division members. According to the classic OAuth scopes reference in the Zoom plugin (part of Anthropic's `knowledge-work-plugins` GitHub repository), all three belong to one permission in the Zoom User category. Its description reads "View divisions", and its name is `division:read:admin`.